**The quick start path and `[DEFAULT]` markers**

The quick start path of the cold-start-interview skill, in Anthropic's commercial-legal plugin (claude-for-legal repository), asks only Part 0 of the interview (role, practice setting, integrations) and the playbook side. Everything else in the config is written with `[DEFAULT]` markers. Afterward a user can take the whole interview with `--full` or redo a single part with `--redo <section>`:

```
/commercial-legal:cold-start-interview --full
/commercial-legal:cold-start-interview --redo <section>
```